Seven parts make up a competitive analysis brief produced with the product-management plugin from anthropics/knowledge-work-plugins. The brief begins with a Competitor Overview and ends with Strategic Implications. Between those two sit Feature Comparison, Positioning Analysis, Strengths and Weaknesses, Opportunities, and Threats, in that sequence. This structure is defined by the plugin's skill named competitive-brief.